I'm curious about the design. Why bother with subagents when Claude could simply call the CRM and email tools itself?

The `/pre-meeting` skill in Anthropic's Claude for Financial Advisors plugin gives two reasons. The first concerns context: raw payloads such as email threads, full holdings tables and an estate look-back stay out of the main Claude's context, so it assembles the prep document from one compact block per source instead of one raw dump per source. The second concerns timing: the extraction work for every source happens at once, rather than one source after another in the main Claude's own reasoning. That is why each source is read by its own `source-extract` subagent.